**SEP-2567: full removal of MCP sessions**

SEP-2567, "Sessionless MCP via Explicit State Handles" (created 2026-03-11, status Final), takes the protocol-level session out of the Model Context Protocol (MCP) completely. It does not keep sessions around as an opt-in capability. A companion proposal, SEP-2575, already lets MCP operate behind load balancers and without sticky routing by dropping the `initialize` handshake, so SEP-2567 justifies the removal on other grounds: list caching, server design and implementation surface.